Failing where someone can see it, or losing reasoning where nobody notices: those are the two outcomes available when a harness edits earlier content and the Claude API enforces its preserved-thinking check on a replayed `thinking` block. The visible one is the 400 error, which needs no configuration. The silent one must be requested and is named `drop_block`. For Claude Fable 5.2, the migration guide labels the second a stopgap, and it can raise output tokens because Claude re-creates the reasoning that was dropped.